Once an organization has 400 or more Claude Tag bundles, it has to free up room by deleting one. That deletion happens in claude.ai: the beta Claude Tag API, available on Claude Enterprise plans, lists, creates, reads and changes bundles, which are the sets of access for Claude attached to Slack channels, but removing one is a claude.ai task. The API signals that the organization has reached this count by returning `bundle_limit_exceeded` in `error.details.error_code`.